**Three Pitfalls About Who Gets Counted: A Comparison from `/validate-data`**

Anthropic's knowledge-work-plugins repository contains a data plugin whose `/validate-data` skill catalogs common data analysis pitfalls. The catalog includes join explosion, survivorship bias, incomplete period comparison, denominator shifting, average of averages, timezone mismatches and selection bias in segmentation, and each entry states the problem and how to prevent it. Three of them concern which users or entities enter a calculation.

| | Survivorship bias | Selection bias in segmentation | Denominator shifting |
|---|---|---|---|
| Problem | Only entities that exist today are analyzed; those that were deleted, churned or failed are ignored. | Segments are defined by the outcome being measured, which makes the logic circular. | The denominator changes between periods, so rates cannot be compared. |
| Example | Studying "current users" misses churned users. | "Power users generate more revenue," when they became power users by generating revenue. | A conversion rate improves because the way of counting "eligible" users changed. |
| Prevention | Ask "who is NOT in this dataset?" before drawing conclusions. | Define segments by pre-treatment characteristics, not outcomes. | Use consistent definitions across all compared periods and note any change. |

The three differ in where the fault enters. Survivorship bias lies in the dataset, as when an analyst looks at "companies using our product" and leaves out those who evaluated it and left, or studies "successful" outcomes without the "unsuccessful" ones. Selection bias lies in the segment definition: the claim "Users who completed onboarding have higher retention" holds because those users self-selected. Denominator shifting lies in a definition that moved over time, as when a churn rate changes because the meaning of "active" was updated.